# Design note: what counts as approval in Claude Code auto mode

A team adopting auto mode in Claude Code, where a classifier screens tool calls in place of routine prompts, has several places to express what Claude may do. They don't carry equal weight.

**Permission rules come first.** Allow, ask, and deny rules apply before the classifier runs. A team that wants a human checkpoint on pull requests adds `Bash(gh pr create *)` to `permissions.ask`, and by default a prompt appears while auto mode stays on for everything else. The rule matches only commands that begin with `gh pr create`.

**The `autoMode` block informs the classifier.** Entries in `autoMode.environment` name trusted destinations, and entries in `autoMode.allow` describe routine actions that should pass.

**Project notes are unreliable as approval.** A statement in the project's `CLAUDE.md` or in auto memory may say that an action is fine, yet the classifier might not count either as your approval. For that reason, add an `autoMode.allow` entry even when those files already permit the action.

**Distribution is central.** Managed settings let an organization deploy `autoMode` configuration to the whole organization.

**Recurring denials signal a gap.** When one destination keeps getting blocked, the classifier is usually missing context. Close the gap by adding that destination to `autoMode.environment`, or run `/auto-mode-setup` so that Claude Code drafts the entries. Afterward, `claude auto-mode config` confirms whether the change took effect.